**Why is the Interceptors Working Group listed as related to the MCP Security Interest Group? I thought interceptors were a separate effort.**

They are handled by a separate group, but the two are connected through enforcement. The Model Context Protocol (MCP) Security Interest Group surfaces runtime security decisions, and interceptors are the primary enforcement point for those decisions. That makes the Interceptors Working Group one of the Security Interest Group's related groups. The same theme appears in the Security Interest Group's shared threat model of MCP attack surfaces, where "interception and enforcement" is one of the areas covered, alongside admission and identity, caller governance, runtime behavior and auditability.